Default effort is the value that the effort parameter takes by default on the Claude API, and it varies by model:

- `high`: Claude Opus 4.5 and Claude Fable 5.2
- `medium`: Claude Opus 5.6, Claude Sonnet 5.6 and Claude Haiku 5.5

All five of these models support the parameter. A Claude model that has no default effort value listed does not support it.